**Reading recent delivery results for a Claude API telemetry destination**

The Claude API records how its most recent deliveries to a telemetry destination (a registered OpenTelemetry destination) turned out, and it does so at two levels. One record concerns the destination, and another concerns a single signal of that destination. Neither is guaranteed to reflect the very latest deliveries, because the recorded values can lag. The destination-level object is `TelemetryDestinationDeliveryHealth`, and the per-signal object is `TelemetryDestinationSignalDeliveryHealth`.